Emotion recognition at work or in education is treated as prohibited, apart from medical and safety exceptions, when Claude classifies a system with the help of one EU AI Act checklist. Real-time remote biometric ID for law enforcement in publicly accessible spaces is also listed (narrow exceptions exist), as is biometric categorization inferring sexual orientation, sex life, religious or philosophical beliefs, union membership, political opinions or race. This is the Article 5 summary in the ai-governance-legal plugin's `/ai-inventory` skill, which is not definitive and carries the tag `[verify against current AI Act text — Article 5]`.